**Three project tag operations in the Admin API (beta)**

Project tags classify a Claude Enterprise organization's usage and cost. On December 10, 2026, the Admin API gained beta support for managing them from your own systems, with three operations: listing your tag keys, adding values to a tag key's list, and setting the tags on claude.ai projects.